`agent.compaction` is the span for context compaction in Claude for M365 add-ins (Excel, PowerPoint, Word, Outlook). Compaction is one of the auxiliary model calls the add-in makes for itself; the short progress headline shown while Claude works and connection checks are others. At an OpenTelemetry collector delivered by an administrator-managed settings document, such as the one Claude for Government delivers, none of these auxiliary calls yields a log record.